What Anthropic can safely ship is determined in part by a defensive security team, Jackie Bow's Detection Platform Engineering group. Anthropic's article about that team explains the reason: product releases at the company are linked directly to security commitments. The policy that creates this link between releases and security is Anthropic's Responsible Scaling Policy.